**Choosing between Terraform and the Claude Tag API**

A team that wants Claude's Slack settings under version control has two routes. Both rely on the Claude Tag API, so start by checking eligibility: the API is a beta (header `experimental-claude-tag-2026-10-21`) offered only to Claude Enterprise organizations.

*Is the rest of your configuration already in Terraform?* Then manage Claude Tag there too. Anthropic's Terraform provider has `anthropic_beta_claude_tag_*` resources that talk to the Claude Tag API for you, which puts edits to Claude's Slack behavior in front of the same reviewers who approve infrastructure changes.

*Do you want to read a plan before anything changes in Slack?* This also points to Terraform, because you can inspect the planned changes before Claude's settings are updated.

*Do you operate your own pipeline?* In that case, skip Terraform and sync settings from version control by calling the Claude Tag API.

Picking Terraform brings two setup requirements on top of the Claude Tag API prerequisites. The first is an Enterprise Admin API key, which the provider takes from the `ANTHROPIC_API_KEY` environment variable. The key must carry the `read:claude_tag` scope, and it needs `write:claude_tag` as well for changes to be applied. The second is a configured provider: install Anthropic's Terraform provider and give `organization_id` in the provider block the ID of your Claude Enterprise organization.

As an example, an operations group that already reviews Terraform plans for its infrastructure fits the Terraform route on both counts. A group with an in-house deployment pipeline fits the direct API route.